Omar's company runs its own git server. He copied the repository's address from the browser, `https://git.example.com/team/plugins`, and gave it to Claude Code expecting a clone of the team's plugin collection. No clone happened.

The cause is how `claude plugin marketplace add` reads its argument when adding a marketplace, a place plugins are installed from. An `http://` or `https://` URL that isn't a recognized git form becomes a `url` source, and Claude Code fetches it as a `marketplace.json` file. A self-hosted git host without `.git` falls into that group. The recognized git URLs end in `.git`, contain `/_git/`, or are `github.com` and `gitlab.com` repository addresses.

To clone the repository, Omar appends `.git`:

```bash
claude plugin marketplace add https://git.example.com/team/plugins.git
```

The plain URL form remains correct for an address that really serves a `marketplace.json`.